**I'm new to covering healthcare and need to lay out the competitors on a simple two-by-two. What dimensions does the Market Researcher agent's reference material give for this sector?**

Healthcare has two listed pairs: care setting × payer mix, and technology enablement × service breadth. Each pair defines one 2x2 matrix, a four-quadrant grid with one dimension on each axis. You would cross care setting with payer mix for one chart, or technology enablement with service breadth for another. The pairs are described as common for the industry in the "Frameworks Reference" file, `references/frameworks.md`, which belongs to the competitive-analysis skill of the Market Researcher agent plugin in Anthropic's GitHub repository anthropics/financial-services.